A finance manager at a young software company is handed a proposal for a new product line. It describes the opportunity at length but never says what it costs or how much sooner the cash would run out. She wants a checklist that every proposal must answer.

The `strategic-brief` command in the chief of staff agent example of Anthropic's claude-cookbooks repository includes one. Its Financial Analysis section is produced via `financial-analyst`, a subagent (a specialist helper agent that Claude coordinates with), and it asks for four things:

```markdown
## Financial Analysis (via financial-analyst)
- Cost/investment required
- ROI and payback period
- Impact on runway and burn rate
- Financial risks and mitigation
```

ROI is return on investment, burn rate is how fast cash is spent, and runway is how long the cash lasts. The first and third items cover the gaps she found, and the fourth pairs financial risks with their mitigation.